Step 1 of the privilege-log-review skill, in the litigation-legal plugin of Anthropic's claude-for-legal repository, is a format check on the privilege log. It confirms that six fields are present: date; author; all recipients (TO, CC and BCC); document type; privilege claimed (attorney-client, work product or both); and a description sufficient to assess privilege without revealing privileged content. Any missing field is flagged for completion before the substantive review begins.